**`get_page_text` is requested, but no handler exists**

A browser executor written for five members may receive a call for a sixth, or for one that the application turned off. Either way the `tool_use` block from Claude's browser use tool needs a reply. In Python, raising inside the dispatch step and catching around it produces one:

```python
result = {
    "type": "tool_result",
    "tool_use_id": block.id,
    "toolset_name": "browser",
}
try:
    name = block.name  # no handler matched this member
    raise ValueError(f"Unknown or unimplemented member: {name}")
except Exception as err:
    result["content"] = f"Error: {err}"
    result["is_error"] = True
```

The reply that comes out is an error result.